**Q: My Zoom WebSocket stays connected but nothing comes through. That has to be a bad token, doesn't it?**

Probably not, going by the fast decision tree in the WebSockets preflight runbook of the partner-built Zoom plugin for Claude (anthropics/knowledge-work-plugins). It associates an invalid token with a different symptom. The tree has three branches:

- **Connection refused/closed** points to an invalid token, a wrong URL, or a subscription config issue.
- **Connected but no events** points to wrong event selection or no triggering activity.
- **Event storms/duplicates** points to missing dedupe/idempotency logic, the code that keeps a repeated event from being processed twice.

Your case is the middle one. Check which event types the subscription has selected and saved, then confirm that something has actually happened in Zoom to trigger them.